**Q: Zoom Video SDK, Linux, C++. How do I get notified of joins, leaves and errors?**

Write a delegate, which is a class that derives from `IZoomVideoSDKDelegate` and overrides its event callbacks, then register an instance with `addListener` on the SDK object. The Zoom plugin's video-sdk/linux skill (anthropics/knowledge-work-plugins) shows callbacks including `onSessionJoin()`, `onSessionLeave()`, `onError` and `onUserJoin`:

```cpp
class MyDelegate : public IZoomVideoSDKDelegate {
public:
    virtual void onSessionJoin() override { printf("Joined session!\n"); }
    virtual void onSessionLeave() override { printf("Left session\n"); }
    virtual void onError(ZoomVideoSDKErrors errorCode, int detailErrorCode) override {
        printf("Error: %d, Detail: %d\n", errorCode, detailErrorCode);
    }
    // onUserJoin and all remaining callbacks go here
};

video_sdk_obj->addListener(new MyDelegate());
```

`onError` receives both a `ZoomVideoSDKErrors` code and an integer detail code. The skill warns that every pure virtual method of the interface must be implemented, so this class is abbreviated.